**Q: Customers choose their own Claude model in our product. How should the code know whether an in-chat system message is allowed, and what's the fallback?**

Work it out before building the request. Whether the Claude API takes a mid-conversation `{"role": "system", "content": "..."}` entry in `messages[]` depends on the model ID and the platform, so branch on those two values. Don't send one as a probe and catch the error.

Where the combination is supported (Claude Opus 5.6 is an example of a supported model), append the system-role message. Where it isn't, place the instruction in a `<system-reminder>` block, which is text inside a user turn.

The fallback is weaker on security. Anything that writes to user-visible input can forge text in a user turn, whereas `role: "system"` is a non-spoofable operator channel.